Dmitri is tidying up a university department's Claude Enterprise setup at the end of term. Several groups of users belonged to courses that have finished, and he would like a cleanup script to remove them all. A few were provisioned by the university's sign-in system, whose directory is still connected.

The Claude Platform Organization API removes an RBAC Group with Delete RBAC Group:

```
DELETE /v1/organizations/rbac_groups/{rbac_group_id}
```

One condition affects his plan. Groups provisioned by an identity provider, which have source type `"scim"`, cannot be deleted via the API while a directory is connected. Because the university's directory is connected, Dmitri's script cannot delete those groups. The restriction is stated for `"scim"` groups, so he aims the script at the groups created via the API, whose source type is `"direct"`.